The Claude Compliance API includes audit log events, which gives an organization a full view across all of its Claude deployments. It is the same API used to programmatically pull activity feed events, chat data, and file content. Enterprise plan organizations and Claude Platform customers in Claude chats have access, whereas organizations on dedicated government deployments such as Claude for Government use a separate Compliance API.